The `--plugin-dir` flag of the `claude` command is how to try one mod from the anthropics/claude-code-playground repository for a single Claude Code session. A mod is a plugin with a hooks module, and the mods need Claude Code 2.1.287 or later. Clone the repository, change into its mods folder, and pass the mod's folder to the flag, here `token-weather`:

```bash
git clone https://github.com/anthropics/claude-code-playground.git
cd claude-code-playground/claude-code/mods
claude --plugin-dir ./token-weather
```